**Q: I assumed the Clinical Trial Protocol skill in anthropics/healthcare does its FDA lookups silently and only hands over a final summary. Is that right?**

No. The skill's research step instructs Claude to always inform the user when it performs regulatory research actions, using fixed status lines for each kind of action:

- Database query: `🔍 Searching [DATABASE] for [terms]...`
- Document review: `📄 Reviewing [TYPE]: [name/number]...`
- Regulation lookup: `📋 Checking [CFR REF] for [purpose]...`
- Results found: `✓ Found [N] results: [summary]`
- No results: `⚠️ No direct matches. Expanding search to [alternative]...`

The skill's example of grouped output looks like this:

```
**Regulatory Database Research**
🔍 Searching Product Classification Database...
✓ Found: Product Code "GEX", Class II, 21 CFR 876.1500
🔍 Searching 510(k) Database for predicates...
✓ Found 12 cleared devices (filtering to top 5)
📄 Reviewing K201234 summary...
```